**Q: We'd like to tidy things up by deleting an active customer's user profile and recreating it. They were on Enterprise Frontier Safeguards and will stay on zero data retention. Any catch?**

Yes, a few. On Claude Platform, a customer whom you still serve should keep the same user profile. If a replacement is unavoidable, it has to stay within the limit on changes.

Sequence is the other catch. Deleting a user profile removes its eligibility mark, which covers both Enterprise Frontier Safeguards (EFS) and zero data retention (ZDR). Since this customer keeps ZDR, move them to a new, approved user profile first, and delete the old profile only after that.